**Q: If I pass a single file to `./scripts/test` in anthropic-sdk-typescript, that file is the only thing that runs, yes?**

Not quite. `./scripts/test` runs the vitest test runner at the repository root and then in each platform package, and extra arguments go to the root run only. Take this command:

```sh
./scripts/test tests/lib/parser.test.ts
```

It narrows the root run to that file, but the platform packages' suites still follow.

The root and the platform packages belong together because anthropic-sdk-typescript is a single pnpm workspace, defined in `pnpm-workspace.yaml`. Within that workspace, only the root `package.json` pins `packageManager`.